"Generate a one-day meal plan for an athlete that meets their dietary restrictions" is the improved opening line in Anthropic's "Building with the Claude API" course, and it immediately tells Claude three things. The action to take is to generate. The thing to create is a meal plan. The key constraints are that the plan covers one day, is for an athlete, and meets dietary restrictions.